Claude Code, Claude Cowork, and Claude.ai handle thinking blocks, the encrypted records of Claude's reasoning, on behalf of the people who use them. As a result, their users have nothing to change for preserved thinking, the Messages API check that returns an error when the system prompt, tools, or messages before a thinking block have been modified. The adjustments fall on certain API integrations, particularly those that rewrite earlier turns in the middle of a conversation.